Two companies have merged, and a finance analyst now pulls numbers from one team's Supabase database and another team's Amazon warehouse. Some of her queries are slow, and some need rewriting to run on the other system. The sql-queries skill in the data plugin of Anthropic's knowledge-work-plugins repository is described as being for this kind of work: writing queries, optimizing slow SQL, translating between dialects, and building complex analytical queries with CTEs (common table expressions), window functions or aggregations. Both of her systems appear in its dialect reference. Supabase is listed under PostgreSQL, along with Aurora, RDS and Neon, and Amazon Redshift has its own entry, as do Snowflake and BigQuery, among others. For each of those four dialects, the reference gives date and time syntax, string functions and performance tips.